**The `"gcp"` form of `provider_config`**

A `provider_config` with `"type": "gcp"` describes a customer-managed encryption key (CMEK) in Google Cloud KMS, and its `key_name` field takes the full key resource name, beginning with `projects/`. The Python SDK call to the Claude Platform Admin API:

```python
client = anthropic.Anthropic()

external_key = client.organization.external_keys.create(
    display_name="<friendly-name>",
    geo="us",
    provider_config={
        "type": "gcp",
        "key_name": "projects/<your-project-id>/locations/<region>/keyRings/<your-keyring-name>/cryptoKeys/<your-key-name>",
    },
)
```

Organizations using Claude Models on Google Cloud (Anthropic managed) set up CMEK with their own platform's steps.